The first characters that Claude generated in Anthropic's daily sales report example were `"total_revenue">$842,567.00</metric>`, and the last were `</report>`. No opening tags appeared in that text, because the developer had already placed them in the `Assistant` turn after giving the whole `<report>` template in the user turn:

```xml
<report>
    <summary>
        <metric name=
```

These developer-supplied lines are a prefill. Claude 4.6 and later models and Claude Mythos Preview do not support prefilling, so the pattern cannot be used with them.